Two rules define the reach of **Policy for new workspaces** in Enterprise Frontier Safeguards (EFS), a beta feature of Claude Platform. First, the policy applies to new workspaces, and workspaces that already exist are not changed by it; to change one of those, follow the steps for turning on EFS for that workspace. Second, Anthropic refuses any request to create or change a workspace when the request breaks the policy.